**Claude Platform on AWS as a Claude apps gateway upstream**

Claude Platform on AWS is the Anthropic-operated Claude API with AWS authentication and AWS Marketplace billing. Claude apps gateway, the private endpoint that Claude Code sessions go through, supports it as an upstream, meaning a service that receives the gateway's forwarded model requests. It can replace Amazon Bedrock or run alongside it. Three things differ from a Bedrock setup: the upstream entry, the credentials, and the IAM permissions. The rest of the AWS example deployment applies unchanged.